**To show a footnote with the quote and the document's name, do I need to slice the original file myself? I have both PDFs and text files.**

No slicing is needed for that footnote. Claude API citations of both kinds, `char_location` (plain text) and `page_location` (PDF), share three fields: `cited_text`, `document_title`, and `document_index`.

```json
{
  "type": "page_location",
  "cited_text": "The exact text being cited",
  "document_index": 0,
  "document_title": "Document Title",
  "start_page_number": 1,
  "end_page_number": 2
}
```

Display `cited_text` as the quote, since it holds the exact text being cited, and use `document_title` as the label. The `document_index` value identifies the document by its 0-indexed position among all document blocks in the request, across all messages. Receiving the quote this way adds nothing to your output token count, because `cited_text` isn't counted toward output tokens.